**Worked example: sorting a host developer's four MCP questions**

A developer building a document-editing host on the Model Context Protocol (MCP) has four open questions and wants to match each to the MCP working group whose focus covers it.

**Question 1: "How can an interactive user interface be delivered over MCP?"** This matches the Apps working group, which focuses on the official extension for interactive user interfaces over MCP. Ido Salomon, Liad Yosef, and Olivier Chafik lead it, and the developer notes the Discord channel `#mcp-apps-wg`.

**Question 2: "How would a tool declare that it takes a file, so that my host can show a native file picker?"** The File Uploads working group exists for this. It works on declaring file inputs for tools and elicitation so that hosts can offer native file pickers. Den Delimarsky is its lead, and its channel is `#file-uploads-wg`.

**Question 3: "Should MCP Resources behave more like a filesystem?"** Although it also concerns files, this question belongs to a different group. The Filesystems working group focuses on aligning MCP Resources with general filesystem semantics. Its leads are Sambhav Kothari, Ola Hungerford, and Daniel Temesgen, and its channel is `#filesystems-wg`.

**Question 4: "What shape does a tool result take, and who is its audience?"** The Core Primitives working group covers tool result shape, stability, and audience, under the Improved Primitives area of the MCP roadmap. Kurtis Van Gent and David Soria Parra lead it, and it uses `#core-primitives-wg`.

The developer ends up with four channels. The two file questions are split by subject: file inputs go to File Uploads, and the semantics of Resources go to Filesystems.